**Before I remove an agent: what becomes of the cron deployment that points at it, and will I see a failed run?**

The deployment ends up archived, and no run is recorded. In Claude Managed Agents (beta), the timing depends on how the agent goes away. Archive the agent, and that same operation archives its scheduled deployment. Delete the agent, and the next scheduled trigger notices that the agent is missing and archives the deployment then. In neither case is a deployment run (the record of a trigger attempt) written, so the run history won't explain the stop. Archiving is terminal: the schedule ends and the deployment can't be modified afterward. An archived deployment does emit a webhook event under **Deployment events**.